**Projects in Claude for research that develops over time**

Projects in Claude suit work that grows over weeks, such as customer persona research. A Project is a persistent workspace whose conversations share context. If initial customer research is uploaded to a Project and new interviews are added weeks later, Claude still has access to the original data. The personas therefore evolve with their previous context instead of starting fresh in each conversation.